**Guided usage for new Claude Code users**

Guided usage is the recommended starting approach for people new to Claude Code in an organization. Users begin with codebase Q&A, smaller bug fixes, or smaller feature requests. They ask Claude Code to make a plan, check Claude's suggestions, and give feedback when it goes off-track. As they come to understand this way of working, they get more effective at letting Claude Code run more agentically.